Graduate students use a LaTeX thesis helper in which Claude Opus 5.6 saves chapter files. Its maintainer wants each save kept inside the thesis folder, and wants Claude told when one is refused. In a hand-written tool loop with the Anthropic Python SDK, `pathlib` does the confinement and an error `tool_result` does the telling:

```python
from pathlib import Path

ROOT = Path.cwd().resolve()

# inside the loop over tool_use blocks, after args = block.input is validated
target = (ROOT / args["path"]).resolve()
if not target.is_relative_to(ROOT):
    tool_results.append({"type": "tool_result", "tool_use_id": block.id, "is_error": True,
                         "content": "path escapes the project root"})
    continue
tool_results.append({"type": "tool_result", "tool_use_id": block.id,
                     "content": run_tool(block.name, {**args, "path": str(target)})})
```

The path is untrusted model output, and resolving it first exposes `..`, absolute paths and symlinks. When the check passes, `run_tool`, the app's own dispatcher, receives the resolved `str(target)` in place of the string Claude wrote, so the location that was checked is the location that gets written.